# Certificate trust behind a TLS-intercepting proxy in Claude Desktop on 3P

Claude Desktop on 3P is the deployment of Claude Desktop that uses third-party inference, such as a gateway or a cloud provider's endpoint. Its network traffic comes from several parts. Two matter most for certificates: the app itself (the window, sign-in, the connection test) and the agent, which is the Claude Code engine that the app runs for sessions in the Claude and Code tabs.

A proxy that performs TLS interception presents its own certificate authority (CA). The app trusts the operating system's certificate store, so the proxy's root certificate has to be installed there.

**Windows.** The root certificate belongs in the computer's (Local Machine) **Trusted Root Certification Authorities** store. A user's own store is the wrong place. After installing the certificate, exit Claude from the system tray and open it again.

**macOS.** Besides trusting the OS store itself, the app configures the agent to trust the System keychain in addition to the bundled CA roots. A corporate CA installed in the System keychain therefore normally works without extra setup.

**Git plugin marketplaces.** Cloning a git plugin marketplace is done by the device's own `git`, which the app launches. That `git` reads git's system-level configuration and not the user's own.

Being installed in the right store is not always sufficient. From Claude Desktop 19.28495.1 onward, the agent can reject a private root or intermediate certificate in two situations: the certificate isn't marked as a certificate authority, or its extended key usage omits server authentication. The symptom is a session that fails with `Unable to connect to API (INVALID_PURPOSE)`. A passing **Test connection** does not rule this problem out.